**Q: After installing `anthropic` 1.x, my type checker complains about `client.completions`, our `Completion` annotations and two constants. Did these move to another module?**

They were removed, so there is no new import path to find. Version 1.x of the `anthropic` Python SDK drops all three pieces of Text Completions, the older prompt-string API: the `client.completions.create()` method that called `/v1/complete`, the `Completion` types, and the constants `anthropic.HUMAN_PROMPT` and `anthropic.AI_PROMPT`. The removal also covers `AnthropicBedrock`, so switching to that client does not bring them back.

Rewrite every such call as `client.messages.create()`. That method takes a `messages` list in place of the prompt string and returns its text as blocks in `message.content`.